Five pauses keep the user in control while Claude builds a Claude Code plugin. The user confirms the purpose following Phase 1, approves the component plan following Phase 2, and agrees to start implementation following Phase 3. Later, the user chooses between fixing issues and proceeding once Phase 6 ends, and decides to continue to documentation once Phase 7 ends. These are the key decision points of the `/plugin-dev:create-plugin` command in Anthropic's plugin-dev plugin.